**Q: I'm not a lawyer. My understanding is that the entity-compliance skill will show me deadlines freely but stops me before logging a filing. True?**

That's right. The update mode of the entity-compliance skill in the corporate-legal plugin (anthropics/claude-for-legal) has a consequential-action gate. Before directing or confirming a filing, Claude is told to read `## Who's using this` in `~/.claude/plugins/config/claude-for-legal/corporate-legal/CLAUDE.md`. If the role there is Non-lawyer, Claude is to ask whether you reviewed the filing with an attorney or a qualified registered agent. A new `last_filed` date, the tracker's record of when a filing was made, is not recorded past that gate without an explicit yes. Tracker reads, deadline reports and "what's due soon" output do not require the gate.